**Reading results straight after `create()`?**

*My PHP script submits a Claude message batch and I assumed the next line could fetch the answers. A friend says I have to wait. Wait for what, exactly?*

Wait for the batch's `processingStatus` property to equal `'ended'`. In the Claude PHP SDK you check it by polling, meaning you call `$client->messages->batches->retrieve($batch->id)` repeatedly and inspect the returned batch each time.

```php
while ($client->messages->batches->retrieve($batch->id)->processingStatus !== 'ended') {
    sleep(30); // an interval of your choosing
}

foreach ($client->messages->batches->resultsStream($batch->id) as $entry) {
    // handle $entry
}
```

Only after the loop exits do you read the output with `resultsStream()`. An ended batch can still hold requests that didn't succeed, so check `$entry->result->type` for `'succeeded'`, `'errored'`, `'canceled'` or `'expired'`.